`tail_kept`, `compaction_summary` and `unknown` with `kind=blocks_replaced` can all be reported by the Claude API's preserved-thinking diagnosis header for one and the same cause: a summary-plus-tail compaction, where older turns are summarized and the newest turns are kept. Which word appears depends on how much was removed, so a single code path produces different words on different conversations. The reliable way to identify this prefix break (a change to the history before a replayed `thinking` block) is the kind, `blocks_removed` or `blocks_replaced`, read together with the attribution lines from the `prefix_diff.py` diff script.